An accounting firm freezes all software during its year-end close. Callum, who looks after the laptops, wants Claude Desktop to stay on the version he tested, and for the rest of the year he wants a say in how long new versions can wait.

Two managed configuration keys cover updates, and both were part of Claude Desktop's baseline set, listed under v1.3036.0 (2026-04-16). `disableAutoUpdates` is a boolean that blocks auto-updates. `autoUpdaterEnforcementHours` is an integer that sets the auto-update enforcement window.

Callum delivers them through MDM (device management), where these names go into a plist or the registry. During the freeze he sets `disableAutoUpdates` to `true`. Afterwards he lifts the block and gives `autoUpdaterEnforcementHours` a whole number to define the window. The types differ, so the first key takes true or false and the second takes a number.